Gambit Robotics, which makes a Claude-powered kitchen device, has three headline results in Anthropic's customer case study. The company achieved about 97%+ successful recipe parses across its pipeline with Claude. It wrote 90% of its code with Claude Code. It also built a working prototype within days of first integrating Claude, a speed that co-founder Nicole Maffeo said let the team test, adjust and validate assumptions almost immediately.